A music streaming team runs Claude's private link to its playlist tools on two clusters. One is managed by Argo CD, and the other was set up with `kubectl apply`. The shutdown snippet they have ends in `helm uninstall`, which doesn't match either deployment.

To stop a Claude Enterprise MCP tunnel stack on these tools, leave out `helm uninstall` and the `&&` before it. On Argo CD, turn off automated sync first. With the install name `mcp-tunnel`, the commands are:

```bash
kubectl -n mcp-tunnel scale deployment/mcp-tunnel --replicas=0
kubectl -n mcp-tunnel wait --for=delete pod --timeout=330s \
  -l app.kubernetes.io/instance=mcp-tunnel,app.kubernetes.io/component=gateway
```

Each install still needs a finishing action when the pods are gone. On Argo CD, the team deletes that install's Application. On the `kubectl apply` cluster, they delete the resources in that install's manifests from the cluster.